An unreachable token endpoint does not immediately stop a workload that calls the Claude API through Workload Identity Federation. The Anthropic SDK caches the access token it received in exchange for the identity provider's JWT, and 120 seconds before expiry it attempts to obtain a replacement. When the endpoint cannot be reached at that moment, requests continue on the cached token, good for about another 90 seconds. This early attempt is called the advisory refresh.